**Was `media-erasure` skipped by mistake?**

*A teammate updated our IAM roles for a new bucket key and touched every role but that one. This is Enterprise Frontier Safeguards customer-owned storage on Amazon S3, with roles we built ourselves. Should I add it?*

Your teammate got it right. When an S3 bucket whose roles came from your own tooling moves to another key, `media-erasure` is the single exception, and every other role must be allowed to use the new key. Spend your review time on `transcripts` and `review` instead. Their write conditions name the key, so those places need the new key as well. Enterprise Frontier Safeguards on Claude Platform is in beta, and this procedure doesn't apply to roles from Anthropic's CloudFormation template or Terraform file, which support one key.